**Code review: per-request middleware in the Anthropic Python SDK**

The change under review times a single Claude API call by adding a middleware to it. A middleware is a function that the SDK runs around the sending of a request. Here `logging_middleware`, `timing_middleware` and `annotation_middleware` are functions defined elsewhere in the application.

```python
client = Anthropic(middleware=[logging_middleware])

message = client.with_middleware(timing_middleware).messages.create(
    model="claude-opus-5-6",
    max_tokens=1024,
    messages=[{"role": "user", "content": "Hello, Claude"}],
)
```

**Scope: approved.** `with_middleware()` leaves `client` unchanged and returns a copy. This request runs both logging and timing, while other requests made on `client` run logging alone.

**Order: worth a code comment.** In the copy, the middleware from the original client is first and the added middleware is last. The request therefore reaches `logging_middleware` before `timing_middleware`.

**Cleanup: do not add any.** The author proposed storing the copy and closing it after the call. The copy uses the same HTTP client as the original, so it should stay open.

**Adding a second one.** The author also asked how to include `annotation_middleware`. Give each function as a separate argument: `client.with_middleware(timing_middleware, annotation_middleware)`. This differs from the constructor, which takes a list in `middleware=[first, second]`.

**Planned async port.** If this module moves to `AsyncAnthropic`, each middleware must be rewritten, because that client accepts async middleware only. Define each with `async def`, forward the request to the next handler with `await call_next(request)`, and use the types `AsyncCallNext` and `AsyncAPIResponse`.